**Q: SSH sessions in Claude Desktop are being refused even though the target server is in our `sshHostAllowlist`. We connect through a bastion on a third-party deployment. What broke?**

The bastion itself most likely needs to be listed. In a breaking change for third-party (3P) deployments, Claude Desktop v3.1623.0 (2026-10-20) extended `sshHostAllowlist` (beta) to cover a session's jump hosts, the intermediate machines that a connection passes through.

Each `ProxyJump` host must be on the list, and so must the host in a `ProxyCommand` written as `ssh -W %h:%p host`. The list must contain the jump host by its `HostName`. Read the error on the refused session, because it names the host to add.